**Overlapping rules and kept approvals in Claude Approvals**

Policies often have overlapping rules. A file under `.claude/`, for instance, matches both a rule with `paths: ["**"]` and a rule with `paths: ["**/.claude/**"]`. A team that wants earlier approvals or classifier answers to go on counting after a push has to account for all of those matches. Claude Approvals expects the setting on each rule that matches the files, so add the `reuse` key to every one of them in `.claude/approvals.yml` instead of to a single rule.